# Reference: the evidence that a grant leaves in events and logs

Verifying a workload authorization grant (beta) in self-hosted Claude Managed Agents means collecting evidence from two places: the session's events and the servers' logs. A grant is the short-lived JWT that the server trades for an agent's OAuth access token, and a `wag` credential in a vault applies it to one MCP server. The sessions below run in this order, before agents rely on the grant.

| Session | Where to look | Expected evidence |
|---|---|---|
| Allowed agent, only the `wag` vault | Events | `agent.mcp_tool_result` with the tool's answer |
| Allowed agent, no vault | Events | `session.error` showing `no credential is stored` for this MCP server's entry |
| Agent unknown to the authorization server, same entry and vault | Logs | `cause` `grant_refused`, `answer` `invalid_grant` |
| Allowed agent, test vault with an extra scope | Logs | `cause` `grant_refused`, `answer` `invalid_scope` |

Each session asks for an MCP tool. If the tool call waits for confirmation, confirm it. The log evidence is found by searching the servers' logs for the session ID.

In the last row, the test vault's credential adds only one thing: a scope that exists but that the agent can't have. That row also has a second way to pass. When the logs don't show `invalid_scope`, the test succeeds only if the administrator confirms that they issued the token without that scope.

Any failure resets the sequence. Fix the cause, wait 5 minutes, and run every step again in new sessions rather than only the one that failed.